Scaling an image from 0.1 up to 2.0 while cropping to the center gives a zoom-in effect in an animated Slack GIF, and scaling from 2.0 back to 1.0 gives a zoom-out. For a more dramatic look, a PIL filter can add motion blur. These figures come from the zoom concept of the slack-gif-creator skill, which Anthropic publishes in its anthropics/skills repository on GitHub.